**How to verify an MCP tunnel release with cosign**

A release of the MCP tunnel stack for Claude Enterprise consists of a Helm chart and two images, `tunnel-gateway` and `tunnel-client`. Anthropic's release workflow signs all three. Neither Helm, Argo CD, nor Docker checks those signatures for you, so run this procedure before each install or upgrade. It needs cosign 3 or later.

1. Open the MCP tunnel releases page and copy the chart version and the chart, gateway, and client digests. Each digest begins with `sha256:`. Don't read them from the registry, because an older signed release passes the signature check too.
2. See whether the signing identity has changed. When it does, the releases page publishes the new `--certificate-identity-regexp` value.
3. Replace the placeholders with your digests and run the script, which checks each artifact's signature and then its provenance.

```bash
(
  set -- \
    --certificate-identity-regexp '^https://github\.com/anthropics/(mcp-gateway|tunnel)/\.github/workflows/publish\.yml@refs/heads/main$' \
    --certificate-oidc-issuer https://token.actions.githubusercontent.com
  for REF in \
    us-docker.pkg.dev/anthropic-public-registry/charts/tunnel@<chart-digest> \
    us-docker.pkg.dev/anthropic-public-registry/images/tunnel-gateway@<gateway-digest> \
    us-docker.pkg.dev/anthropic-public-registry/images/tunnel-client@<client-digest>
  do
    cosign verify "$@" "$REF" > /dev/null &&
      cosign verify-attestation --type slsaprovenance1 "$@" "$REF" > /dev/null &&
      echo "Verified $REF" || exit 1
  done
)
```

4. Count the lines that start with `Verified`. Three lines mean that the chart and both images passed, and you can deploy by these digests. If you use a private registry, copy the release into it. Any count below three means that the release must not be deployed.

Keep the digests afterward. If you add a TLS-intercepting forward proxy's CA certificate to the images, the builds start from these verified digests.